**I need to pull data from Instagram, Reddit and Google Maps for a project. Does one skill in the Apify plugin cover all three, as I've been told?**

Yes, all three appear among the sources named for `apify-ultimate-scraper`. The Apify plugin's listing in the Claude marketplace describes that skill as a "Universal AI-powered web scraper for any platform." The sources it names include Instagram, Facebook, TikTok, YouTube, LinkedIn, X/Twitter, Google Maps, Google Search, Google Trends, Reddit, Airbnb and Yelp. That set spans social networks, several Google services, and sites such as Airbnb and Yelp. The words "universal" and "any platform" are the listing's own description of the skill.